**Troubleshooting AI use in a small business with "AI Fluency for small businesses"**

The Claude Academy course "AI Fluency for small businesses" teaches the 4D Framework (Delegation, Description, Discernment, and Diligence) in five parts. Each problem below points to what the course offers for it.

**AI interactions lack context about the business.** The opening part, "Introduction and AI Fluency framework" (2 lessons), has learners state their values, goals, and constraints so that future interactions start from the right context.

**The team expects too much from AI.** "How AI works" (1 lesson) explains what today's AI can and cannot do reliably. The course teaches the capabilities and limits of generative AI, hallucinations and knowledge cutoffs included, so that expectations for business use are realistic.

**Staff act on AI research without checking it.** "The Description-Discernment loop" (1 lesson) is the relevant part. That loop is practiced on real research: writing context-rich prompts, then evaluating the output critically before acting.

**Nobody is sure what to automate.** Learners are taught to judge which repetitive tasks suit AI automation and which should stay human-led.

**Good results are hard to repeat.** After "The Delegation-Diligence loop" (1 lesson) comes "Putting it all together" (2 lessons), where learners build a repeatable AI-augmented workflow. It uses Product, Process, and Performance Descriptions, with Diligence planned for each stage.

**The business has no AI use policy.** That final part also produces a short, honest policy covering transparency, accountability, and worries about AI dependency. Learners apply the complete 4D Framework to a real task from their own operations as well.